**Q: My slow tool is still working, yet Claude returned `end_turn`. I thought that meant everything was done. Should I nudge it with "Please continue"?**

With async tools in the Claude Messages API, `end_turn` doesn't guarantee that every tool call has finished. Async tools let you answer a call with `status: "running"` while the work is in progress, and Claude can end its turn before that call completes. Send the call's result when it's ready.

Skip the nudge if the response is empty while an async call is still running. The "Please continue" continuation prompt, a new user message sent as a last resort after an empty response, should not be used in that situation. A basic handler that simply prints text on `end_turn` won't wait for the running call, so async tool code needs to account for it.